Discomfort with the terminal was the problem Travis Bryant ran into when he tried Claude Code. Bryant is Anthropic's Head of US Mid-Market GTM (go-to-market). What changed things, he says, was getting "the same engine in an interface I can work in", which let him delegate work and trust it would be completed. The product he credits with providing that interface is Claude Cowork.